**Q: I found anthropics/claude-code-playground on GitHub. Since it's under the Anthropic account, is it an official product?**

No. The README of anthropics/claude-code-playground states plainly that it "is not an official Anthropic product." It is a playground of Claude Code setups, skills and demos, made up of things that Anthropic's developer relations (DevRel) team found useful or fun and wanted to share. The Anthropic DevRel team maintains the repository, so the material does come from people at Anthropic, but it is that team's informal collection and should not be confused with a product release.